The marketing-monday skill in Anthropic's Small Business plugin tells Claude never to invent attribution or a competitor move in the weekly growth brief, because both kinds of claim get repeated to other people. It also forbids reporting CRM forecast value, the deal values held in the customer relationship management tool, as revenue. The skill states the principle behind that rule as "Deal values are hopes; invoices are facts."